Within one Messages API request, Claude might create a data-cleaning script, run it from the shell, view the file again and edit a faulty line. The shell step is a Bash command, used for system operations. Creating, viewing and editing, including writing the code itself, are file operations. Neither has to be declared separately, and any combination works in the same request, because both come automatically with the Claude API's code execution tool.